**Effort is at `max`, yet the later requests in my tool loop have no thinking. Shouldn't `max` make Claude think on every step?**

It doesn't guarantee that. In a Claude API tool loop, a request that only processes tool results can skip thinking at any effort level, and `xhigh` and `max` are no exception.

Most of the reasoning typically happens in the first request after the user's input. A loop with substantial thinking at the start and little or none after tool results is therefore normal. Claude determines the need for thinking again on each request, so a missing `thinking` block on a follow-up request doesn't by itself indicate a configuration mistake.